Prefer `httpx2.alias_httpx()` to per-module import edits when an application's other `httpx` code shares clients, transports or exception types with `anthropic` Python SDK 1.x. The SDK works with `httpx2`, the maintained fork of `httpx`, and the alias makes `import httpx` and `import httpcore` resolve to `httpx2` and `httpcore2` everywhere in the process, so both sides use the same classes. Call it before any `httpx` or `httpcore` import, because a late call raises `RuntimeError`. The advice applies to applications; a library edits its imports.

```python
import httpx2

httpx2.alias_httpx()
```